**Q: I put `compact_20260112` in my betas list to turn on Claude API compaction. It's the same string everywhere, isn't it?**

They are two different strings. The beta for native compaction, which replaces the earlier conversation with a summary, is `compact-2026-01-12`, written with hyphens. The context edit's type is `compact_20260112`, with an underscore and an unbroken date. The first belongs in `betas`, and the second is the `type` of an entry in the `edits` list of `context_management`. As Python arguments:

```python
betas=["compact-2026-01-12"],
context_management={
    "edits": [
        {
            "type": "compact_20260112",
            "trigger": {"type": "input_tokens", "value": 180_000},
        }
    ]
},
```

Change your betas list to the hyphenated name and keep the underscore form for the edit.